Rafael is moving a code-review assistant over to tools hosted elsewhere. His old code has one function per tool, and whenever Claude asks for a tool, his server runs the matching function itself. He wonders whether those functions still get called after the move.

They don't, once the tools come from a Model Context Protocol (MCP) server. In an MCP-based application, executing tools is the MCP server's job. When Claude responds with a tool use request, Rafael's application server recognizes that Claude wants to run a tool, but it does not execute the tool directly. It asks the MCP client, the bridge between his server and the MCP server, to run the tool with the arguments that Claude specified. The client then sends a `CallToolRequest` to the MCP server and receives the execution results in a `CallToolResult`.